**Are two retries enough for a loop with long-running tools?**

*I've never touched the retry settings of the Anthropic SDK client. Is there any reason to change them for an agent that uses async tools on the Messages API?*

Yes, raise them, for example with `max_retries=10` on the Python client. Async tools let background work continue after you answer a call with a `tool_result` whose `status` is `"running"`, so your loop often has jobs in progress while it sends requests. The SDK's default is 2 retries, and a short API overload can use those up and end the loop within seconds. If your loop has a `finally` block that cleans up, that block then stops the work that's still running.